**Can I just resume the same runner after Claude's output fails schema enforcement? I figured it would retry by itself.**

The Claude SDK tool runner (beta) doesn't resend that turn for you. When a turn stops with `schema_enforcement_failed`, the stop reason that models later than Claude 5.5 can use for the rare response that doesn't match your schema, the runner exits its loop. There are two variations. The loop doesn't exit at that point if your code changes the messages during the same turn. And if you set a JSON output format, the runner can raise a parse error instead, so handle that path as well.

To try again, build a new runner and give it a message list that leaves out the failed turn.